A flower-delivery chatbot's weekly report shows three flagged messages as "missing" while the rest loaded normally. The developer wants to know whether to wait or to move on.

When only some message reads (Safety Cases API requests to read a flagged message) return 404, the error can be temporary. Check the request against the limits on message reads first, and then try again later.

If the 404 lasts, these possible causes apply on Claude Platform, Claude Platform on AWS, and Claude Models on Google Cloud (Anthropic managed) alike:

* The message has expired.
* The message is no longer flagged.
* None of your Safety Cases lists the message.

Each platform has further possible causes, such as messages sent with a user profile. For a message that stays unreadable, look for its Transcript in the Case bucket if the workspace has one, and otherwise use your own logs.